Kenji sources fasteners from shops in two countries. The quotes use different currencies, one names none, another leaves tooling and delivery blank, and one supplier has not replied. He fears the blanks will make a bid look cheap and quick.

The bid comparison in the Claude for Manufacturing plugin's supplier-quote-request skill does not rank bids in different or unstated currencies against each other. Nothing is converted, and each price stays as stated. The skill also applies the rule "Absent is not zero": a missing tooling price is "not stated", not $0, and a missing lead time is not the fastest.

Below the tables, the comparison lists who has not responded, with days past due taken from `supplier-loop.md`. It also lists every off-format bid, meaning one with a mandated field missing or in another shape, along with its `fields_missing`.